Fine-grained tool streaming is a Claude API feature that sends a tool's input to the client while Claude is still generating it. The server neither buffers the input nor validates it as JSON first. Skipping the buffering step shortens the wait for the first fragment of a large parameter, for example a document or a block of code that Claude passes to a tool. That makes the feature a fit for latency-sensitive applications.